Hana, a freelance developer, has agreed to connect a veterinary clinic's booking system to the staff's Zoom chat. She has already decided whether messages will appear as a user or as a bot, and now she wonders where to register her project and obtain its keys.

The Team Chat get-started guide in the Zoom plugin, part of Anthropic's knowledge-work-plugins repository, covers this as the app and credentials step of a Zoom Team Chat integration. It has three parts, in order:

1. Create a General App (OAuth) in Zoom Marketplace.
2. Configure the app's scopes and feature settings.
3. Gather the credentials from the app config.

The credentials come from the app's configuration, so the app has to exist first. For more detail on setup, the guide points to `concepts/environment-setup.md`.